Anyone looking for directions on evaluating the summarization guide in the Claude Cookbooks should read `evaluation/README.md`, found inside the `capabilities/summarization` directory of anthropics/claude-cookbooks on GitHub. The `evaluation/` folder that holds this file also contains the evaluation scripts for "Summarization with Claude", and those scripts use Promptfoo.